For a while during a credential change on a Claude Enterprise MCP tunnel, the tunnel has both an old and a new token active. That overlap is intended: an install of the tunnel stack that hasn't been switched yet still depends on the earlier token and would disconnect if it were revoked. Only when no install relies on it does an Owner revoke the old connect token, which is the credential that the stack's tunnel client reads on starting.